**`redacted_thinking` blocks in the Claude API**

A `redacted_thinking` block is a content block that holds Claude's internal reasoning in encrypted form. It appears in extended thinking responses, where Claude normally outputs its step-by-step reasoning in `thinking` blocks. Occasionally safety systems flag that reasoning. When they do, some or all of the thinking block is encrypted and returned as a `redacted_thinking` block. In the Python SDK, the encrypted content is found in the block's `data` attribute.